The New Relic connector for Claude has six retrieval tools and four listing tools. The retrieval tools start with `get_`: `get_dashboard`, `get_distributed_trace_details`, `get_entity`, `get_log_statistics`, `get_metric_statistics` and `get_synthetic_check_statistics`. The listing tools start with `list_`: `list_alert_conditions`, `list_alert_policies`, `list_available_new_relic_accounts` and `list_change_events`. Each name is taken from the tools shown on the connector's Claude marketplace page.